Marta, a freelance developer, passes along a client's one-line brief: put Zoom video in our app. She can't tell whether the client means embedded Zoom meetings or a custom video experience, and she wonders whether Claude will guess or bury her in questions.

The plan-zoom-product skill in the Zoom plugin for Claude covers this in the third step of its workflow: "If the request is ambiguous, ask one short clarifier before locking the recommendation." A clarifier here is a clarifying question. The instruction carries a condition, a limit and a timing. It applies when the request is ambiguous, it allows one short question, and that question comes before Claude settles on a Zoom surface, the product or interface to build on.

Marta's brief fits two of the skill's categories, embedded meetings and custom video, so she can expect a single brief question ahead of the recommendation.